**Why `#123` isn't clickable in Claude Code**

*Claude said "this is the bug from #123" and I can't click it. I assumed any hash plus a number gets linked to my current repo. Bug?*

That's expected behavior. Claude Code links an issue reference only when Claude writes it in the two-part form `owner/repo#123`, meaning an owner name, a slash, a repository name, and then the issue number. A bare `#123` has neither owner nor repository, and Claude Code leaves it as plain text.

If you want something to click, ask Claude to write the reference out in full as `owner/repo#123`, outside any code formatting. Your terminal also needs to support hyperlinks, and your git remote should be on a host that gets links, such as github.com, a GitHub Enterprise host, or gitlab.com.